**Why an old output cap may be too small**

An answer of familiar length can get cut off on Claude Sonnet 5 if the `max_tokens` cap on total output was calibrated on Claude Sonnet 4.6. Identical text costs roughly 30 percent more tokens on the newer model, with the precise amount varying by content and workload shape. The reason is the new tokenizer that Claude Sonnet 5 uses.